Copying a full traces address ending in `/v1/traces` into a Claude OpenTelemetry destination's base URL field is a mistake, because the Claude API supplies that ending. What belongs there is the HTTPS base, built on a hostname and not an IP address, with a path prefix if your platform uses one, such as `https://gateway.example.com/otlp`. The field in question is **OTLP endpoint URL**. Setting a **Traces endpoint URL** changes things: the API then sends to that address instead.